Thinking blocks from earlier turns stay in context on Claude Haiku 5.5, and they add to the input tokens of the conversation. Claude Haiku 4.5 handles them differently, keeping only the blocks from the latest turn. Code migrated between the two models should plan for this even when its requests don't set `thinking`, since adaptive thinking is on by default on Claude Haiku 5.5. Older blocks can be removed with thinking block clearing.